**Can MDM force-enable artifact apps in Claude Desktop?**

*Can I push an MDM key that turns artifact apps on across the fleet? How quickly do these keys apply?*

You can't enable anything that way. Device policy (MDM) keys for installed artifact apps, a beta, only turn features off in Claude Desktop. You set a key to `false` on macOS or DWORD `0` on Windows, and it applies to every account on the computer.

There are separate keys for three scopes: one turns off installed apps, one turns off app permissions together with full access, and one turns off full access alone.

Turning a key off takes up to about five minutes, and turning it back on needs a restart of Claude Desktop. To allow apps on a Team or Enterprise plan, use Organization settings > Artifacts.